**We've run dashboards for years, so I'm curious about scope. Does the Claude Code ROI Measurement Guide stop at cost numbers and leave developer output and team adoption to us?**

No, it goes past cost. The Claude Code ROI Measurement Guide, in the anthropics/claude-code-monitoring-guide repository on GitHub, also tracks productivity metrics and team analytics. Under productivity it lists PR count (the number of pull requests), commit frequency and session duration. Under team analytics it lists usage by developer and adoption rates. Those two groups sit next to cost metrics and token usage among the key metrics that the guide tracks for Claude Code.